To have a customer-managed encryption key set for the US region of a user profile on Google Cloud's Agent Platform, POST this JSON body to `https://api.anthropic.com/v1/user_profiles/$USER_PROFILE_ID/providers/google/data_controls`:

```json
{"cmek": {"type": "enabled", "external_key_ids": {"us": "ekey_01SDCCSbTxrXDpWc1phhtcfK"}}}
```

The `"enabled"` type switches the control on, and the `us` entry gives it the one key that an active control needs at minimum. Because `storage` is absent, bucket settings do not change. The operation is the Claude API's beta Update Google-Managed Data Controls.